**Q: New to Macs here. I'm trying to give Claude Code background sessions folder access, but I can't tell which entry is theirs in the privacy settings. Also, the error came back after an update.**

In either macOS list, Files and Folders or Full Disk Access, the entry may be labeled Claude Code, or it may carry the path or file name of the `claude` binary. That file name can be a bare version number such as `2.1.316`, which is easy to overlook.

If `Operation not permitted` shows up again after Claude Code updates, check the list for a new entry, for instance one named for the new version. When you find one, grant it access as well.